While reviewing a pull request, Mei-Ling notices that a junior developer's script for adding people to a Workspace sends no version header. She wonders whether the request is incomplete and, if she asks for the header, which value to suggest.

For the Claude API's Create Workspace Member endpoint, a beta organization endpoint, the `anthropic-version` header is an optional string. The script is therefore not missing a required version header. If the team prefers to state a version, Anthropic's reference example sends `2026-10-21`:

```bash
curl https://api.anthropic.com/v1/organizations/workspaces/$WORKSPACE_ID/members \
    -H 'Content-Type: application/json' \
    -H 'anthropic-version: 2026-10-21' \
    -H "Authorization: Bearer $ANTHROPIC_API_KEY" \
    -d '{
          "user_id": "user_01WxYzAbCdEfGhJkMnPqRsTu",
          "workspace_role": "workspace_user"
        }'
```

Mei-Ling marks her comment as a suggestion and pastes the `anthropic-version: 2026-10-21` line for the developer to add.